Weighting equity and debt for a cost of capital calculation requires a denominator, and one Anthropic skill uses enterprise value (EV). Market cap divided by EV gives the equity share, and net debt divided by EV gives the debt share: `Equity Weight = Market Cap / EV` and `Debt Weight = Net Debt / EV`. The weighted average cost of capital then follows as `WACC = (Cost of Equity × Equity Weight) + (After-tax Cost of Debt × Debt Weight)`. This method is specified by the `dcf-model` skill in the model-builder plugin of the anthropics/financial-services repository.